**Error codes of the Claude API Delete File endpoint**

Delete File (`DELETE /v1/files/{file_id}`, in the Claude API's beta reference) lists four specific error codes, and every one of them comes with HTTP status 400:

- `claude_code_key_creator_not_member`
- `cmek_key_disabled`
- `cmek_key_network_blocked`
- `organization_on_hold`

These four are not the only possible failures. Like any method of the Claude API, the endpoint can also return the general HTTP errors.